**In code review I found we attach the `message-threads-2026-08-12` header by hand to each Messages API call and pick "create" or "continue" ourselves. Is that the normal way?**

It works, but Anthropic recommends the SDK thread helper for message threads (beta), the feature that keeps a conversation on the server briefly so later requests carry only new messages. In Python and TypeScript you get the helper from `client.beta.messages.thread(...)`. It adds the beta header for you and issues the create request on the first turn, so both pieces of your hand-written logic go away.

```python
import anthropic

client = anthropic.Anthropic()
thread = client.beta.messages.thread(model="claude-opus-5-6", max_tokens=16000)
thread.send({"role": "user", "content": "Hi! I have a question about an order."})
```

The helper needs Python `anthropic` 2.2.0 or TypeScript `@anthropic-ai/sdk` 1.2.0, or a later release.